One missing input does not take a Claude for Manufacturing skill off Infor M3 altogether. The skill is instructed to keep reading everything else from M3, to replace only the unavailable input with its existing fallback for a disconnected ERP, and to name that input and the reason in the output. An error from an M3 tool call is handled by informing the user and switching to a file export. These instructions are in the plugin's shared file `erp-connectors.md`.